**Worked example: reading one member's effective spend limit row**

An admin of a Claude Enterprise organization checks two members through the Spend Limits API. The call is `GET /v1/organizations/spend_limits/effective`, made with an Enterprise Admin API key holding `read:spend_limits`. List parameters repeat their name with brackets for each value:

```text
user_ids[]=user_01AbCdEfGh&user_ids[]=user_01JkLmNoPq
```

The response has a `data` array of member rows and a `next_page` field. Here is Jane's row:

```json
{
  "scope": { "type": "user", "user_id": "user_01AbCdEfGh" },
  "actor": {
    "type": "user_actor",
    "user_id": "user_01AbCdEfGh",
    "name": "Jane Smith",
    "email_address": "jane@example.com",
    "deleted": false
  },
  "amount": "50000",
  "currency": "USD",
  "period": "monthly",
  "source": { "type": "seat_tier", "seat_tier": "enterprise_standard" },
  "spend_limit_id": "spl_01XyZaBcDeFgHiJkLmNoPq",
  "period_to_date_spend": "31402.5"
}
```

Jane's $500.00 cap comes from the `enterprise_standard` seat tier, as `source` shows. Her `period_to_date_spend` of `"31402.5"` is in cents with a fractional part, or $314.025 accrued since the period started. Had it read `"0"`, the spend reading might simply have been unavailable for the moment, which is why this number is informational and not transactional.

The `period` is the window for enforcement and reset. Being `monthly`, the only supported value, it restarts at 00:00 UTC on the first of the calendar month. Parsers should nevertheless accept unknown periods. A limit's identity is the pair `(scope, period)`.

The `spend_limit_id` can be passed to `GET /v1/organizations/spend_limits/{id}` to inspect the configured row. If that row's `amount` is `null`, it means only that no numeric limit is set. Whether a member is unlimited or held to included usage must be read from an effective row like the one above.